`limited` networking in a Claude Managed Agents environment places a condition on agents that declare MCP servers: those servers have to be permitted before a session can start. One route is `allow_mcp_servers: true`. The other is to add the domain of each MCP server to `allowed_hosts`:

```json
{
  "networking": {
    "type": "limited",
    "allowed_hosts": ["mcp.example.com"]
  }
}
```

With neither in place, the request to create the session fails with a 400, and the error names the hosts that were blocked.